**Kickoff worksheet: a live caption-cleanup feature on Claude Platform**

Fill in these three prompts before naming a Claude model. The sample answers come from a team that tidies captions during video streams.

**1. Which features and capabilities must the application have?**
*Sample answer:* Short text in, corrected text out. The task is straightforward and repeats constantly.

**2. How fast must the model respond?**
*Sample answer:* Very fast, because viewers are watching live.

**3. What is the budget?** Count development spending as well as production usage.
*Sample answer:* Small for the prototype, and tightly watched at launch volume.

**Reading the answers.** They point to Claude Haiku 5.5, the model to consider when the lowest latency and price are the priority. It is the suggested first pick for real-time applications, high-volume intelligent processing, cost-sensitive deployments that still need strong reasoning, and subagent tasks.

Beginning there is the efficiency-first approach. It works best for initial prototypes and development, strict latency requirements, cost-sensitive implementations, and simple tasks at high volume, and this feature matches all four. The benefits are rapid iteration and lower development costs, and for many common applications this starting point is often sufficient.

**A note on question 2.** Someone may suggest fast mode, a feature that raises output speed by up to 2.5x. It has two conditions: it is billed at premium pricing, and only supported Claude models offer it. The premium has to be checked against the answer to question 3. The effort parameter on several Claude models makes a different exchange, giving up intelligence to gain both speed and lower cost.